One hour is all a Zoom Team Chat bot's access token lasts, and there is no refresh token to extend access. Once the hour is up, the bot's app asks for a fresh token using its Client ID and Client Secret, which are the credentials the flow calls for. The Zoom plugin's OAuth flows guide (anthropics/knowledge-work-plugins) gives these terms for Zoom's Client Authorization (Chatbot) flow.